"Dropped" is the status for a failed single change in a measured latency search, the staged weighing of many speed changes to a Claude API workload on an eval. A change receives it for failing the quality bar by more than the noise, or for failing by more than the noise the limit on the second wait, a wait tracked besides the chosen one. It also applies when the change made the thing it targets measurably worse. A one-line reason accompanies the status.